**What do the icon colors in Claude Code's agent view mean?**

The icon that begins each row in agent view (`claude agents`, research preview) signals the background session's state through color and animation:

- **Animated** means Working: Claude is running tools or generating a response.
- **Yellow** means Needs input: Claude is waiting on something only you can supply.
- **Dimmed** means Idle: there's nothing to do, and the session is ready for your next prompt.
- **Green** means Completed: the task finished successfully.
- **Red** means Failed: the task ended with an error.
- **Grey** means Stopped.

The icon's shape carries a separate meaning from its color, so read the two independently.